**Watching tool changes and resource updates separately in MCP**

An MCP (Model Context Protocol) client that wants one notification channel for changes to the tool list and a different one for updates to resources does not have to merge them. It is allowed to open both and run them side by side. What tells them apart is the JSON-RPC request ID on each opening request, a `SubscriptionsListenRequest` with the method `subscriptions/listen`. This design comes from SEP-2575 (created 2025-06-18, Standards Track, status Final). Because that proposal records the design as accepted and omits later protocol changes, implementers should check the current specification.